**Troubleshooting: the coordinator's status badge flickers during a workflow run**

*Product:* Claude Managed Agents, dynamic workflows (beta header `managed-agents-2026-04-01`). A workflow run is a job that the agent starts and that the server carries out on session threads it creates.

**Symptom 1: the primary thread appears to change status constantly, or shows as terminated.**
The lifecycle events of a run's threads, `session.thread_created` and the `session.thread_status_*` family, are cross-posted to the primary thread. Their thread webhooks fire too. A handler that attributes every status event on the primary stream to the coordinator is therefore showing other threads' states. Check `session_thread_id` on each status event before updating a badge. Message events from run threads are not cross-posted.

**Symptom 2: worker rows can't be sorted by run.**
Read `workflow_run_id`, which is set on each run thread and on the `session.thread_created` event announcing it, and is `null` for all other threads. Don't rely on `agent`: a thread running an agent from `workflows.predefined_agents` carries the same kind of snapshot as a delegated roster thread.

**Symptom 3: a worker marked "finished" resumes, or a finished worker has no recorded output.**
An `idle` run thread may still continue, so idle is not final. The thread is done at its `session.thread_status_terminated` on the primary stream. That event is silent on whether the thread returned a result, and no event records the result handed to the workflow. Label the row "done", not "succeeded".

**Symptom 4: the UI waits forever for the run's report.**
After `workflow_run.status_ended`, the server gives the agent an ending notice and the agent takes a turn on it. The notice appears on no stream, so an `agent.thread_message_received` from the run never comes. Remove that wait and follow the events of the agent's turn instead.